**Handling help requests from breakout rooms (Zoom Video SDK, Windows)**

Help requests from breakout rooms, known as subsessions in the Zoom Video SDK for Windows, reach an app through two separate delegate methods on `IZoomVideoSDKDelegate`. An incoming request from a subsession arrives with a handler pointer named `pHandler` in `onSubSessionUserHelpRequest`. The outcome of a request arrives as a value named `eResult` in `onSubSessionUserHelpRequestResult`.

```cpp
void onSubSessionUserHelpRequest(ISubSessionUserHelpRequestHandler* pHandler) override {}
void onSubSessionUserHelpRequestResult(ZoomVideoSDKUserHelpRequestResult eResult) override {}
```